Every time the maintainer of a trivia-night app wants to test a question idea against Claude, he creates a throwaway script, runs it once and deletes it. Anthropic's command-line tool removes that step. The tool's command is `ant`, and a single shell line installs it:

```bash
curl -fsSL https://platform.claude.com/install/ant.sh | sh
```

After installation, the `messages create` subcommand sends a request to the Messages API straight from the terminal:

```bash
ant messages create \
  --model claude-opus-5-6 \
  --max-tokens 1024 \
  --message '{role: user, content: "Write a trivia question about volcanoes"}'
```

Three flags carry the request. `--model` takes the model ID, here `claude-opus-5-6` for Claude Opus 5.6. `--max-tokens` sets the token limit, here 1024. `--message` holds the role and the content of the turn, wrapped in single quotes for the shell. Releases of the CLI are published at github.com/anthropics/anthropic-cli/releases.